In-house counsel at a hospital group supports HR on about twenty employees who are currently away from work for family or medical reasons. Each absence has its own dates, and she worries about missing the moment when a decision has to be made.

Leave Tracker, part of the `employment-legal` plugin in Anthropic's Claude for Legal, is built for this. It monitors open leaves, follows FMLA, CFRA, PFL and ADA deadlines, and raises decision-point alerts. Many agents in the same plugin start from a slash command, but Leave Tracker is a scheduled agent, so it runs on a schedule without one. Its alerts and deadlines, like every output of the Claude for Legal plugins, are drafts for attorney review. She still makes and owns the legal call on each leave.